**One directory, both splits**

After each round, the eval runner has produced a trace for all cases, so `traces/` mixes train transcripts with held-out test ones. Giving that folder to the subagent that proposes changes to a Claude-powered app would expose test data. Hill-climbing practice is to enumerate specific `vN/traces/<id>_rep<k>.json` paths, or copy those files to a scratch directory, and to instruct the analyzer to leave the rest of `traces/` unread. Whether a file qualifies depends on its `<id>` appearing in `_state.json.train_ids`.